A pub-quiz publisher has a home-made loop. Its script asks an agent for twenty questions, scores the batch on difficulty spread, topic variety and unambiguous answers, then writes a fresh chat message listing the shortfalls and repeats until the scores look acceptable.

Claude Managed Agents has an event built for this pattern of working, grading and revising. Sending `user.define_outcome` to a session starts a rubric-graded iterate loop, in which the agent iterates on its work while it is graded against a rubric, meaning a set of criteria for the result. The publisher's three scoring rules are natural material for that rubric.

The event goes to `POST /v1/sessions/{id}/events`, the endpoint used for the other session events. It is distinct from `user.message`, which sends a user message; `user.define_outcome` is the type to choose when the goal is to start the graded loop.